**Git submodules in a Claude Desktop on 3P plugin marketplace**

A git submodule doesn't work as a plugin folder in a marketplace repository, because Claude Desktop on 3P doesn't fetch submodules. The plugin goes missing from the **Plugins** page, which shows "Some plugin files couldn’t load" and can also show "1 configured marketplace couldn’t load". To fix it, replace the submodule with the plugin's own files, committed as regular files. If the marketplace entry's `ref` pins a commit, update `ref` as well.